"Can you just send me these numbers every Monday morning?" asks the owner of a small auto repair shop, who is using Anthropic's Small Business plugin.

The plugin has no scheduler of its own, so its chain-seams guide gives Claude two paths that depend on the runtime, the environment Claude is running in. Where the runtime provides real scheduled tasks, Claude is to create one and confirm what it will do and when: "Set. Monday 7am, and it will land in this chat." Where it does not, Claude is to say so plainly and offer a recurring calendar block, which takes one line and actually fires. The guide's wording is: "I can't run this on my own on a Monday. Want a recurring 7am Monday block on your calendar that says 'run the report pack'? Then it's one message from you and thirty seconds from me."